**Q: I maintain a custom status line for Claude Code and want it to show what percentage of the context window is used. My understanding is that all the context data for this arrived in 2.0.65. True?**

Only partly, because it came in two steps. Claude Code 2.0.65 added context window information to the status line input, meaning the data that Claude Code supplies to the status line. The `current_usage` field came later, in 2.0.70, and that field is the addition that enabled accurate context window percentage calculations. For an accurate percentage, look to `current_usage` from 2.0.70 rather than the 2.0.65 addition alone.